# A risk manager's morning with an agent, in sequence

This walkthrough follows the daily commentary and limit-breach workflows that Anthropic describes in its guide "The AI investment firm".

**The agent reads.** Every morning it takes in positions, sensitivities and market data. It also reads the output of the firm's coded checks against risk limits, investment guidelines and concentration limits.

**The agent explains and drafts.** It sets out what moved, by desk and by asset class, points to any position that sits near a limit, and writes a draft of the sign-off commentary.

**If a limit is flagged, Claude investigates.** In the limit-breach use case, a program compares the firm's positions with each risk limit and flags breaches and near-breaches alike. Claude takes each flag, identifies the trades that caused it, and offers a first view of how serious it is. It then drafts the escalation, and the risk manager reviews that draft.

**The risk manager asks questions.** Suppose a manager wants to know more about a position that the commentary flagged. The commentary agent answers follow-up questions of this kind with the context of prior days. It also logs the reasoning behind everything it produces.

**The risk manager reviews and signs off.** The guide states the outcome this way: "Risk managers review drafted commentary before they sign off, and can trace each explanation to the data as it stood that morning."